# Position and cost: how far back a change reaches in the Claude API prompt cache

The damage that a change does to the Claude API prompt cache depends on where it lands. The cache matches an exact prefix, rendered in the order `tools`, `system`, `messages`, and a differing byte invalidates everything after it. The earlier the change, the more content is reprocessed.

Two changes lose everything. One is switching `model`: caches are scoped to a model, so a conversation that moves to another model partway through finds none of its entries. The other is altering the tool list, which renders at position 0. Reordering counts just as much as adding or removing a tool. For this reason, an application with modes such as "browse" and "checkout" keeps its tools fixed and conveys the mode through message content, or offers Claude a tool that records the mode transition.

The system prompt is nearly as sensitive, since it also sits at the front of the prefix. A line such as "current date: X", "mode: Y" or "user name: Z" interpolated there invalidates all downstream content whenever the value changes.

The cheapest position is the end. A message added at turn 5 invalidates nothing before turn 5, so dynamic context belongs late in `messages`. Where mid-conversation system messages are supported, it takes this form after a user message:

```json
{"role": "system", "content": "mode: checkout"}
```

Claude Opus 4.8, 5, 5.5 and 5.6, Claude Fable 5, 5.1 and 5.2, Claude Mythos 5, 5.1 and 5.2, Claude Sonnet 5.5 and 5.6, and Claude Haiku 5.5 accept it without a beta header, subject to platform. Elsewhere, including Claude Sonnet 5, the same information goes as text in a user message.